Large sessions can be cut off for good on their next turn when a rollback of self-hosted Claude Managed Agents brings back smaller limits. The guard against this depends on the release you return to. For 0.16.x or older, add nothing for session size, since the server fails to start if these settings appear. For later targets, give the old files any higher value that you set for `limits.max_model_request_bytes` or `limits.max_event_read_bytes`.